**Our AWS bill lumps all Bedrock usage from the Claude apps gateway under one identity. Can we see which developer spent what?**

Yes. Out of the box, the Claude apps gateway signs every Amazon Bedrock request with one credential, so AWS sees a single IAM principal for all developers. To split it up, give the Bedrock upstream in `gateway.yaml` an `assume_role` block, which names an IAM role the gateway assumes through AWS STS, and add `session_name: email` to it. The gateway then signs each developer's model requests with their own assumed-role session, named by their email address. You need a gateway running Claude Code v2.1.281 or later for this.

```yaml
upstreams:
  - provider: bedrock
    region: us-east-1
    auth: {}
    assume_role:
      role_arn: arn:aws:iam::123456789012:role/claude-gateway-bedrock-user
      session_name: email
```